**App content on a widget with no permission prompt**

Content from a connected app can show up on a Claude-made Android home screen widget without any permission request when a scheduled task delivers it. Most apps linked to Claude are within that task's reach, even those added afterward. To end the flow of new content, the user deletes the task. Removing what already arrived is less complete: copies can outlast a deleted widget, for instance in the chat that created it. These rules cover custom widgets in Claude for Android (beta; Pro, Max, and Ultra plans).